At the end of a conference, Yuki's Python script tries to produce hundreds of attendance certificates, and the Claude API begins turning requests away because too many arrive at once. Her workaround, resending each failed request instantly, doesn't help. The script uses Anthropic's `pdf` skill, part of Claude Skills (beta), and it has hit rate limits. The Claude Cookbook notebook "Introduction to Claude Skills" (October 2025) suggests three responses. One is to implement exponential backoff for retries, meaning that the wait grows longer after each failed attempt. Another is to use batch processing when there are multiple files to create. The third is to consider upgrading the API tier for higher limits. Yuki replaces her instant resend with backoff, processes the certificates in batches, and raises the tier question with the organizers.